# How a file can reach Claude without an Inference hooks check

Turning on **Check files**, a beta option of Inference hooks for Claude Enterprise organizations, sends the organization's AI security server a file frame for each covered file and waits for an allow or deny verdict. It does not follow that every upload is inspected. Several paths bypass or weaken the check.

The first is coverage. **Check files** is off by default, and even when it is on, a file check doesn't cover every upload.

The second is an outdated server. The protocol tells a server to allow frame types that it doesn't recognize, so one without file-frame rules normally answers `allow` to every file. No **Failure handling** setting changes this, which is why the rules belong on the server before the switch goes on.

Sampling is the third. When **Requests inspected (%)** under **Rollout** is below 100, files and requests outside the sample proceed uninspected, even under **Block the request**. At 0, inspection is off.

Size is the fourth. **Largest file size (MB)** takes whole numbers from 1 to 30 and defaults to 30. For a covered file above the limit, **Files over the limit** decides the outcome. **Block (default)** refuses it, except in shadow mode or outside the rollout percentage. **Allow with no check** passes it without a file frame, so a member could dodge inspection by enlarging a file. Turning **Check files** off removes the size limit altogether.

The last path is the plan. An organization that moves to a HIPAA-ready Enterprise plan loses its file checks, and the settings page gives no notice. Organizations on that plan, along with a few other organization types, don't see the file settings.